**Q: I came across a listing called "CoinDesk" in the Claude marketplace. What is it?**

That listing is the CoinDesk Data & Indices Connector. It appears in the Claude marketplace under the short name "CoinDesk", with the tagline "Access Live & Historical Crypto Data, Indices". The connector provides digital asset market data of two kinds: real-time data and historical data. A user can therefore look at the crypto market as it stands now and also at how it looked in earlier periods. According to the listing's own description, this data is "powered by institutional-grade infrastructure".